Ingrid administers developer workstations where `CLAUDE_CODE_DISABLE_NONESSENTIAL_TRAFFIC` is set. A developer complains that installing a Claude Code plugin as `name@marketplace` doesn't find a newly listed plugin, although that form normally refreshes the marketplace's catalog first.

The environment variable is the reason. Claude Code skips the refresh before a `name@marketplace` install, whether through `/plugin install` or `claude plugin install`, in these cases:

* The marketplace was added from a local `file` or `directory` source, or is defined inline in settings with a `settings` source
* A seed directory supplies the marketplace
* Claude Code refreshed the marketplace within the last 30 seconds
* `CLAUDE_CODE_DISABLE_NONESSENTIAL_TRAFFIC` is set
* Managed settings block the marketplace

The last case goes further than the others: when managed settings block the marketplace, Claude Code refuses the install as well.